The evaluations in the Claude Cookbook RAG guide (July 2, 2024) are meant to mirror a production evaluation system for Retrieval Augmented Generation, and they can take a while to run. Running them in full may bring a user up against rate limits, depending on that user's usage tier. For anyone trying to conserve token usage, the guide suggests skipping the full end-to-end eval.